**Q: I created a session through Anthropic's beta API with an S3 mount and some opening messages, but the sandbox never came up. Should I send those messages again?**

Don't send them again. With Create Session (`POST /anthropic/v1/sessions`), messages that the session accepted in `initial_events` are kept if the sandbox does not start.

The situation you hit follows from how S3-backed sessions are created. In a session that has an `s3_mount` or `s3_object` resource, a request with `initial_events` tries to start the sandbox but does not wait for it. The session is created even when the sandbox fails to start, so a successful create call doesn't tell you the sandbox is running. In such a session, `session.error` events report problems such as a failed mount or copy.